`agent_identity.actor.enabled` (`CMA_AGENT_IDENTITY__ACTOR__ENABLED`) decides whether a self-hosted Claude Managed Agents server puts two actor claims in the agent token of a tool call. It is `true` by default. The `actor_sub` claim holds the subject of the caller who created the session. The `actor_iss` claim holds the `issuer_url` of the entry in `auth.issuers`, the list of accepted OpenID Connect issuers, that this caller signed in through. The claims carry no statement that the caller approved the tool call.